To keep its event loop free during a slow tool, a Python client for async tools in Claude Managed Agents (beta) launches the tool on a background thread, then may message the agent again and continue through the stream. It needs the tool's name to pick the code, the input to run it, and the call's ID for the result. All three come from the `agent.custom_tool_use` event. Here `deploy` is the program's own function that runs the tool and sends its result.

```python
if event.type == "agent.custom_tool_use" and event.name == "deploy":
    threading.Thread(target=deploy, args=(event.id, event.input)).start()
```